**Q: My understanding is that the QuickDesign skill bans "compose a new frame" prompts outright when there's an avatar photo. Is that so?**

No. The QuickDesign skill's avatar reference restricts compose-style prompts, which ask the image model for a freshly rendered frame, but keeps them for cases that actually need a new frame. It names four. The setting must change, as in "she's now in a kitchen, not a bedroom". Several things change at once, such as outfit, pose, setting and lighting. The uploaded photo is too far from the target composition for editing to be viable, for example a portrait when the target is full-body. Or the user explicitly asks for a "polished" or "studio" look. Otherwise edit-style prompts remain the default for UGC (user-generated content) ads.